`output_config` is the parameter that carries a raw JSON schema for structured output on `client.beta.messages.create()` in version 1.x of the `anthropic` Python SDK. The schema dict goes under its `format` key. Version 0.x took the same dict as `output_format`, a parameter that 1.x dropped from this method. `Order` below is a Pydantic model.

```python
# 0.x
client.beta.messages.create(..., output_format={"type": "json_schema", "schema": Order.model_json_schema()})

# 1.x
client.beta.messages.create(..., output_config={"format": {"type": "json_schema", "schema": Order.model_json_schema()}})
```